Time to first token (TTFT) and time to first visible output are different measures on the Claude API, and they can point in opposite directions. A Claude model that thinks before producing its first output delays the moment when something visible appears. Such a model can show its first output later than another candidate even though its TTFT is shorter. This matters when choosing a model for latency.